For a weekly digest email at a ski resort operator, a developer needs each Claude security item's name and a short status word, and wants a stable key for matching rows between weeks.

The Compliance API's Security posture results endpoint, available to Claude Enterprise organizations, provides these. For each control (a recommended setting or practice) that it lists, the response gives `id`, `display_name`, and the result in `rating`. The identifier is the same for every organization. A Python lookup covers all four ratings:

```python
LABELS = {
    "passed": "Passed",
    "failed": "Failed",
    "not_attested": "Not attested",
    "descriptive": "Descriptive",
}
```

`not_attested` marks a manual control with no attestation, a person's recorded statement, in effect, and `descriptive` means not rated. An accepted risk in effect counts as `passed` on an automatic or manual control, though the control is not in place. An automatic control attested as Completed while its check fails is `failed`.